An independent animator making a short film with recurring characters has two complaints about AI video: waiting for each shot breaks her flow, and her lead character looks different from scene to scene. She asks whether an agent could get past either problem.

Runway's expectation, as given in Anthropic's case study, is that Runway Agent, its Claude-based agent that directs media models from one conversation, will get better with every advance in those models, including the ones Runway builds. It names two paths. As models get faster, Runway expects the agent to become more of a live collaborator that creates a shot in seconds, letting a user try an idea and change direction on the spot. As models hold the same character, product or style across every shot, it expects the agent to take on bigger work. Both are Runway's forecasts, tied to future model progress.